**I was tabbing through a table in Claude Docs and an extra row appeared at the bottom. How do I undo that, and how would I delete the whole table?**

Pressing Tab in the last cell of a Claude Docs table adds a row. Cmd+Z on Mac or Ctrl+Z on Windows removes it again.

To delete the table, put the cursor in a cell and make sure nothing is selected. Press Cmd+F6 (Ctrl+F6 on Windows) to move to the table's "More actions" button, then press Return (Enter on Windows). The menu that opens lets you comment on the table, react to it, or delete it.